Of the three ways to build with Claude, Claude Managed Agents hands Anthropic the largest share of the implementation. Anthropic hosts the runtime, and it hosts the agent loop and tool execution as well. A developer who wants all three hosted should use this path. The other two paths keep more with the developer: the Claude Agent SDK runs in a process the developer operates, and the Messages API has the developer write the loop and run the tools and infrastructure.